When one Compliance API integration has to reach all the organizations in a Claude Enterprise tenant, the credential it needs is a Compliance Access Key created for the parent organization. You make that key through the procedure for keys under Centralized Management, at admin.claude.com, and skip the ordinary steps on the claude.ai API settings page. If the integration should see one organization and nothing else, create a single-organization Compliance Access Key, whose access stops at that organization.